A tip object in `spinnerTipsOverride.tips` defines one custom Claude Code spinner tip. It needs v2.1.247 or later and is honored from user, `--settings` and managed settings.

- `id` (required): up to 64 letters, digits, `.`, `_` or `-`. With duplicate ids, the first entry is used.
- `text` (required): one line of up to 500 characters. ANSI escapes and control characters are stripped, and whitespace is collapsed.
- `cooldownSessions`: sessions to wait before the tip repeats, `0` to `1000`, default `0`.
- `priority`: order among tips unshown equally long, higher first, `-10` to `10`, default `0`.

```json
{ "id": "review", "text": "Run /review before opening a PR", "cooldownSessions": 5 }
```